**Questions and Answers on Access, Tools and Reporting in Adspirer Retail Media Ads**

*How much access does the plugin have?*
Adspirer Retail Media Ads, a plugin on the Claude marketplace, has full read and write access to campaigns on Amazon Ads and Walmart Connect. It plans, launches and optimizes those campaigns.

*Can it change spending on its own?*
Its listing says that the user's approval is needed on every spend-affecting change.

*Which tools does it provide?*
There are eight:

- `activate_ad_accounts`
- `amazon_ads_read`
- `amazon_ads_write`
- `get_connections_status`
- `get_tool_schema`
- `get_usage_status`
- `walmart_ads_read`
- `walmart_ads_write`

*Does it work with more than one account?*
Yes. Multi-account and multi-marketplace management are part of the plugin, which is built for agencies and brands alike. Moving from one brand or account to another is done in conversation, and an agency can report to clients across its whole book.

*Which metrics does it cover?*
Its analytics include spend, impression share and conversion rate, along with CPC (cost per click), CTR (click-through rate) and ROAS (return on ad spend). They also include ACoS and TACoS, which stand for advertising cost of sales and total advertising cost of sales.

*What reports go beyond those metrics?*
The plugin offers search-term reporting and wasted-spend audits. It also reports at the placement level, showing where a user is winning impression share and where they are losing it.